An estimator clicks between the 50-piece and 200-piece prices on a comparison page, then says he wants to talk about the second vendor. He pauses, unsure whether any of that has triggered something. The supplier-quote-request skill of Claude for Manufacturing states the rule as "Looking is not choosing." Viewing an option, switching a quantity break on a page, or saying which option to discuss next sends nothing, places nothing and records no selection. Clarification drafts stay unsent and sit below the comparison and recommendation. If a vendor later restates its bid and the comparison is revised, the revision keeps the earlier comparison recoverable, and it never overwrites a recorded decision. The estimator can explore the options knowing that a decision is recorded only when the buyer states one.